The purpose of an eval is to show whether a Claude-powered application is working. It does this by running the app on example inputs and grading the outputs. The need for one typically comes up just ahead of a change, such as migrating to a new model, rewriting a prompt or adding a tool, when the developer has to know whether that change helped. The `claude-api` skill provides the `/claude-api build-eval` command for constructing one.